A beekeeping Q&A site receives a refusal that includes a fallback credit token. Its developer attaches the token to a retry built by the usual request helper, which also names backup models, and the retry isn't accepted.

The helper adds the `fallbacks` field of server-side fallback, in beta on the Claude API. That field works with two betas only, `server-side-fallback-2026-07-01` and `server-side-fallback-2026-06-01`. With any other `server-side-fallback` beta it returns a 400 error.

Both betas are also fallback credit betas, which explains the token. A refusal under either one has the token fields and can return a token, even when the request used `fallbacks`. The restriction is on sending: a fallback credit token and `fallbacks` aren't accepted in the same request. The site's retry must leave `fallbacks` out when it carries the token.